Can you read the enforced settings of your parent organization by putting its own ID in the request path? No: only the organizations linked beneath the parent are accepted as targets. Permission matters as well, since a Compliance Access Key that lacks `read:compliance_org_data` is turned away with 403 Forbidden. Both rules belong to the effective organization settings endpoint of Anthropic's Compliance API, which returns the settings in force for one linked organization.